Twenty segments and 1,024 bytes are the upper limits on where a memory can sit in a memory store when the Anthropic Terraform provider declares it. At least one segment is needed, after a leading `/`, and empty, `.` and `..` segments are ruled out. So are U+2028, U+2029, format characters and control characters. The string has to be in Unicode Normalization Form C, and upper and lower case count as different. These rules govern the `path` argument of `anthropic_beta_memory`, where `/projects/foo/notes.md` is a valid value.